The `system_actor` exclusion keeps automatic changes out of the sample Security posture rules on `accepted_risk` and `control_failed`. An automatic change, such as an attestation that ended (`lapsed`), keeps its `status` in the Compliance API Activity Feed even though it is not an acceptance. Without the last line, this rule would match such changes too:

```sql
type == "org_security_control_attestation_updated"
AND status == "accepted_risk"
AND actor.type != "system_actor"
```